"The feeling that our agency suddenly has the same operational tempo as our revenue management team" is how one luxury-cruise client account summed up its working relationship after Claude-based agents joined the human team handling its campaigns. The agency in question is JAKALA, the data and AI company based in Milan, and the remark refers to its hybrid agent model. Anthropic's case study of JAKALA reports the quotation without naming the client.